# How to tag Claude for M365 telemetry with an environment label in the manifest

Claude for M365 (Claude for Excel, PowerPoint, Word, and Outlook) can send audit telemetry to an OpenTelemetry collector that you operate. In a direct-provider deployment on Amazon Bedrock, Google Cloud Vertex AI, Microsoft Foundry, or an LLM gateway, the `otlp_resource_attributes` key attaches your own attributes to the resource of every span and log record sent to that collector. It helps when the collector or tracing backend routes or filters on resource attributes, or when you want to record a span's team or user. The metrics that the add-in sends to Anthropic do not get these attributes.

1. **Write the value.** It is one string of `key=value` pairs separated by commas. No value may contain a comma, and a pair with an empty key or empty value is ignored.
2. **Check for collisions.** Reusing a key that the add-in already sets, such as `service.name`, replaces the add-in's value with yours.
3. **Encode it.** In the manifest URL, percent-encode every space, `&`, `#`, `+`, or `%` inside a value.
4. **Append it to the taskpane URL.** The manifest suits a value shared by all users. Manifest XML requires `&` to be written as `&amp;`:

```text
https://pivot.claude.ai/?gateway=1&amp;m=excel3p-1.0.0.1&amp;otlp_endpoint=https://otel-collector.example.com&amp;otlp_resource_attributes=deployment.environment=prod
```

5. **Choose the side of the `#`.** Each time the add-in loads, the browser sends whatever follows `?` to `pivot.claude.ai`. The example above, an environment name, sits in the query string. When a value names a person or a team, place the key after `#` instead.

With this URL, every user's spans arrive labeled `deployment.environment=prod`. The key is ignored when users sign in with a Claude account.